**I use a custom base URL with my Claude Managed Agents sandboxes on Kubernetes. I figured `public: true` is only for `api.anthropic.com`, so should I use `cidr`?**

It depends on the address. In the `cma-sandboxes` chart, `egress.cmaServer` says where the Claude Managed Agents (CMA) server is, as exactly one of three forms:

- `public: true` covers `api.anthropic.com` and also a custom base URL on a public address.
- `pods` gives the `namespace` and `matchLabels` of a server running in this cluster.
- `cidr` is for a server on a private address outside the cluster, such as `10.20.0.5/32`.

A custom URL on a public address takes `public: true`. With `pods` or `cidr`, `port` is the server's port. Helm refuses an `egress.cmaServer` that names no location or more than one.